Someone who keeps expense data in Expensify and wants to search or analyze it from Claude needs a connection between the two products. The Claude marketplace lists one under the name Expensify. What it supplies is the Expensify MCP server, which lets a user connect Claude directly to their own Expensify account for that purpose.